**Q: I'm new to this. Putting Bear, Base and Bull side by side as three columns seems like the tidiest layout, so I assume that's what Claude is told to do in the dcf-model skill?**

It is told the opposite. The dcf-model skill in Anthropic's financial-services repository flags this structure as wrong:

```csv
Assumption,Bear,Base,Bull
Revenue Growth FY1,10%,13%,16%
Revenue Growth FY2,9%,12%,15%
```

With a single row per assumption across scenarios, it is hard to see how assumptions evolve across years within one scenario, and harder to compare scenarios over the full projection period. The skill instead calls for a separate block for each scenario (Bear, Base and Bull), with assumptions running horizontally across the projection years inside each block. That arrangement lets a reviewer of the discounted cash flow model read each scenario's assumptions as a cohesive set.